"Seu próximo banco," Portuguese for "your next bank," is the second half of the tagline on a plugin page in the Claude marketplace that also offers visitors an "Add to Claude" option. The full line is "PicPay. Seu próximo banco.", and the page it heads belongs to PicPay. It sits in the plugins part of the marketplace on claude.com, under the path /marketplace/plugins/picpay.